# What a row of Claude connector usage data contains

Organizations on a Claude Enterprise plan can measure how members use connectors with Get Connector Usage, a beta organization analytics endpoint of the Claude API. The call needs an API key with the `read:analytics` scope and accepts an optional `anthropic-version` header:

```bash
curl "https://api.anthropic.com/v1/organizations/analytics/connectors?date=2026-09-15" \
    -H 'anthropic-version: 2026-10-21' \
    -H "Authorization: Bearer $ANTHROPIC_API_KEY"
```

The response has a `data` array of `BetaAnalyticsConnectorActivity` objects. Each object is a row of usage metrics for one connector.

**Identity.** Rows sort and paginate on `connector_name`, the stable key. That field usually holds a readable name, but some rows carry an opaque connector id in it. For those rows, `connector_display_name` supplies a human-readable label, looked up when the request runs among the organization's connectors, including ones that have since been removed. A `filter[]=connector_name:{value}` filter matches such rows by that label too.

**Surfaces.** Four objects divide the activity by where it happened:

| Field | Surface |
|---|---|
| `chat_metrics` | Claude.ai |
| `claude_code_metrics` | Claude Code |
| `cowork_metrics` | Cowork |
| `office_metrics` | Office Agent |

The Office object goes one level deeper, with separate `excel`, `outlook`, `powerpoint` and `word` entries.

**An optional fifth object.** Chat and Cowork unified is the mode that puts Cowork's features inside claude.ai chat. Connector use recorded while members had it turned on appears in `chat_cowork_unified_metrics`, whose `chat` entry covers chat conversations and whose `sessions` entry covers Cowork sessions. Where the mode is not available, the response omits the field altogether, so a parser cannot assume the key exists. In date-range mode (a request with `starting_date`), any count inside it that cannot be computed comes back null.